Learning Output Style, a Claude Code plugin, is intended to develop hands-on coding skills. Its marketplace listing on claude.com names three kinds of work that users implement themselves while the plugin's learning mode is active: business logic, error handling strategies and architectural decisions. The user writes this code personally during the session instead of receiving it finished.